In an interactive Claude Code session, a credential script configured in project settings (`.claude/settings.json`) or local settings (`.claude/settings.local.json`) waits until the workspace trust prompt has been accepted. The same script can also be configured in user or managed settings. Out of the box Claude Code runs no such script, because the key is unset. To enable one, give its shell command line as a string under `apiKeyHelper`:

```json
{
  "apiKeyHelper": "/bin/generate_temp_api_key.sh"
}
```